**Delivering peer messages to a session that runs without asking**

To have a message delivered to a recipient session that runs without asking, a host using the Claude Agent SDK for TypeScript can state which permission class the sending session has. When the message is of the same class as the recipient, it is delivered. This ability arrived in version 0.3.234 and applies to a peer `origin` injected by the host, where the sender's class is declared as `fromMode`.